Turning scattered design material into one consolidated intermediate representation of a company's whole design system takes three kinds of work: resolving conflicts, mapping design tokens and understanding component variants. The inputs can be documentation files, Figma tokens, npm packages, GitHub repositories and Storybook sites. In StackBlitz's Bolt, the design system agent, which runs on the Claude Agent SDK, does this autonomously once a user points it at those materials.